More than 500,000 clinical trials from 221 countries and territories are registered in one place, the largest registry of its kind, which the National Library of Medicine (NLM) runs at the National Institutes of Health (NIH). Someone who wants Claude to look up those studies, compare their outcome measures, or help with clinical, regulatory or patient-supporting work can give it access through the registry's API v2. The tool for that is the ClinicalTrials.gov connector, a remote connector that links Claude to ClinicalTrials.gov.